**A published page that needs to call a connector**

Omar builds a hosted support overview with the TypeScript Agent SDK and wants the page to call a connector when it runs. Later he plans a static version that needs no such access.

The `Artifact` tool's `capabilities` field, available in Agent SDK v0.3.235 or later, declares the runtime capabilities the page uses, keyed by capability name, such as the connectors it may call. The artifact service validates the declaration and rejects a publish that names a capability the account can't use or supplies an invalid config. Omitting the field on a redeploy keeps the stored declaration, so the static version must clear it with `{}`:

```json
{
  "file_path": "overview.html",
  "url": "<URL of the existing artifact>",
  "capabilities": {}
}
```

The tool is off by default in Agent SDK sessions, and API-key sessions don't meet the artifacts availability conditions for publishing.